Priya, a platform engineer at a logistics firm, manages the company's Slack channels for Claude Tag with Terraform. She wants one report showing where three settings come from: whether Claude is on, which environment its sessions run in, and what it does while a Slack guest is present. She wonders whether each setting needs separate handling.

It does not. In the Anthropic Terraform provider, a public beta, the `anthropic_beta_claude_tag_slack_channel` resource has read-only `sources.enabled`, `sources.environment_id` and `sources.guest_policy` attributes. Each reports the settings level its setting comes from, and all three have the same six read-only nested levels:

```
default
slack_channel
slack_default
slack_grid_channel
slack_parent_channel
slack_workspace
```

Because the shape is shared, Priya's report can check the same six names under each attribute. All of them are read-only, so to change a value she edits `settings`, not `sources`.